**Q: Which part of the invention-intake screen is most urgent, and why?**

Screen 4, public disclosure and bar dates. In the `/ip-legal:invention-intake` skill of Anthropic's claude-for-legal ip-legal plugin, this screen asks whether the invention has been disclosed, sold, offered for sale or publicly used. The skill calls it "the most time-sensitive screen" because the answer "can kill patentability absolutely, or start a clock that cannot be stopped." Claude sorts the disclosure status into one of three categories: 🔴 likely barred, 🟡 clock is running, or ✓ clear.